`cache_creation_input_tokens: 0` is the only sign that a prompt prefix was too short for Claude prompt caching. Each Claude model has a minimum cacheable prefix, and the value depends on the model. A prefix below it isn't stored even when a `cache_control` marker is present, and the Claude API returns no error. For example, a prefix under 1024 tokens won't cache on Claude Opus 4.8.